A subtitle-translation service reaches Claude through Amazon Bedrock (bedrock-runtime) and makes plain single-request calls, one per scene. When a batch of episodes runs late, its developer can't tell whether video processing or the Claude requests took the time, and he assumes that going through a cloud provider rules out built-in visibility.

OpenTelemetry tracing in the Anthropic SDK is available here. On Amazon Bedrock, Amazon Bedrock (bedrock-runtime), Claude Models on Google Cloud (Google managed), and Microsoft Foundry, it works for the Messages API on all models. The SDK creates the spans, timed records of each request, inside the application, and the application's exporter ships them out.

He upgrades the SDK, registers a tracer provider before the first call, and calls the SDK from inside his own per-scene span so that request spans nest under it. The Messages API is the only API listed as supported on those four platforms; Managed Agents isn't listed.